Players of a murder-mystery party game can rewind their interrogation of a suspect and reword a question they asked several turns ago. The game runs on Claude Sonnet 5.6 (`claude-sonnet-5-6`) through the Claude API, and it resends the whole conversation each time, including the thinking blocks (the model's reasoning from earlier replies). Ordinary turns succeed, but requests made right after a rewind sometimes come back with a 400 error.

The pattern matches a documented behavior. On Claude Sonnet 5.6, a request can be rejected with a 400 error when earlier turns have been edited and thinking blocks are sent back with them. Adaptive thinking is always on for this model, so thinking is part of how it works. The reason for the rejection is explained under "Preserved thinking" at https://platform.claude.com/docs/en/build-with-claude/preserved-thinking, which the developer should read before redesigning the rewind button.